Every morning Daniel, a data engineer, starts Claude Code with the same worktree name and the sandbox turned on. He expects to see his teammates' newest merges, but the files keep showing the state he left behind.

A worktree is a separate working directory with its own branch. Claude Code resets a reopened one to the default branch only under certain conditions, and one of them is that the sandbox is not restricting file writes in the session. Reusing a name under the sandbox therefore leaves Daniel at the old tip.

With the sandbox and the default `"fresh"` base (the `worktree.baseRef` value that branches from the remote's default branch), the fix has two steps. He fetches first, then passes `--worktree` a name that is new:

```bash
git fetch origin
claude --worktree pipeline-tuesday
```

The new worktree starts from the latest default branch.